**Using skills that connectors serve**

Connectors can serve skills, and members of a Claude organization are allowed to use them through the setting called Skills over MCP. If that setting is changed, the activity feed of Anthropic's Compliance API (`GET /v1/compliance/activities`) shows its state before and after as nullable booleans in `previous_value` and `current_value`. The entry is part of the `updates` array of a `ClaudeOrganizationSettingsUpdated` activity and has the type `skills_over_mcp_enabled`.